# Code Review: The `handle_tool_search` Handler

This review covers the Python function that answers Claude's calls to `tool_search`, the tool-finding tool in the Claude Cookbook recipe "Tool search with embeddings" (November 24, 2025). Its logging lines are omitted here.

```python
def handle_tool_search(query: str, top_k: int = 5) -> list[dict[str, Any]]:
    results = search_tools(query, top_k=top_k)
    tool_references = [
        {"type": "tool_reference", "tool_name": result["tool"]["name"]} for result in results
    ]
    return tool_references
```

**Delegation.** The handler does no scoring of its own. It passes `query` and `top_k` to `search_tools`, which compares embeddings (vectors that represent meaning) and hands back entries shaped as `{"tool": TOOL_LIBRARY[idx], "similarity_score": float(similarities[idx])}`. That shape explains the lookup `result["tool"]["name"]`.

**Return value.** Although each entry holds a complete definition, the handler keeps only the name. What it returns is a list of `tool_reference` content blocks, each pointing at a tool, such as `{"type": "tool_reference", "tool_name": "get_stock_price"}`. Neither the schema nor the score appears in a block.

**Ordering.** Inside `search_tools`, the line `top_indices = np.argsort(similarities)[-top_k:][::-1]` sorts matches from highest score to lowest. The list comprehension preserves that order, so the first reference is the strongest match.

**Caution on weak matches.** Neither function applies a minimum score; selection is by rank alone. The recipe's test call `handle_tool_search("stock market data", top_k=3)` shows the effect. It found `get_stock_price` at 0.524 and `get_market_news` at 0.469, then filled the third slot with `calculate_compound_interest` at only 0.244. All three became references, and nothing in the blocks marks the last one as a poorer fit.